"Convert to task" is a control in the conversation header of the classic side panel of Claude in Chrome, the Chrome extension for paid plan users. Clicking it saves a workflow that was completed over several chat messages as a shortcut, meaning a repeatable saved workflow. The classic side panel also lets a user save a single prompt: hovering over a prompt already sent in chat reveals an icon that stores it directly as a shortcut.